An on-call engineer for a car-rental support bot on Claude Fable 5.1 opens the logs of a successful response and finds this, with no idea what it reports:

```json
{
  "input_transformations": [
    {
      "type": "thinking_mismatch_allowed",
      "path": "messages.1.content.0",
      "reason": "prefix_binding_mismatch"
    }
  ]
}
```

The Claude API adds `input_transformations` when a request carries the beta header `thinking-binding-controls-2026-08-01`. An entry of type `thinking_mismatch_allowed` marks a thinking block that failed the prefix check and still reached Claude. That check compares the content before a block with what was recorded when Claude produced it. The `path` names the block, here `messages.1.content.0`, and the `reason` is `prefix_binding_mismatch`. Every such block gets an entry of its own, so three entries mean three blocks. This no-error outcome can occur on Claude Fable 5.1 when `prefix_mismatch_behavior` is unset, and those blocks are billed.